An aquarium-supply store's developer added a second workspace's compartment ID to the AWS KMS key policy and assumes the edit is finished. The store uses a customer-managed encryption key (CMEK) on Claude Platform on AWS, and its policy also lists full workspace ARNs.

Before the key is attached, an irreversible step, the workspace has to appear in every list the policy has. The compartment ID goes in `StringEquals`, and the workspace ARN goes in each `aws:SourceArn` array, including the one on the `kms:DescribeKey` statement. The encryption statement's condition becomes:

```json
"Condition": {
  "StringEquals": {
    "kms:EncryptionContext:anthropic:compartment_uuid": ["<FIRST_COMPARTMENT_UUID>", "<SECOND_COMPARTMENT_UUID>"]
  },
  "ArnLike": {
    "aws:SourceArn": [
      "arn:aws:aws-external-anthropic:<REGION>:<AWS_ACCOUNT_ID>:workspace/<FIRST_WORKSPACE_ID>",
      "arn:aws:aws-external-anthropic:<REGION>:<AWS_ACCOUNT_ID>:workspace/<SECOND_WORKSPACE_ID>"
    ]
  }
}
```

The ARN ends in the workspace ID, which starts with `wrkspc_`, not the compartment ID. Workspaces already using the key stay in each list.